Testers of Amara's museum guide app report that the very first question after installing takes a few seconds longer than later ones. One tester only learned that the device was unsupported after typing a prompt.

Her app uses App Attest authentication in Claude for Foundation Models, the beta Swift package for the OS 27 betas. The first request on a fresh install attests the device with Apple, which takes a few seconds, once per install. She can pay that cost at app launch:

```swift
let model = ClaudeLanguageModel(name: .sonnet5, auth: .appAttest(clientID: "clid_..."))
try await model.authenticateIfNeeded()
```

The call throws if attestation fails, for example with an unregistered client ID or an unsupported device, so the app finds out before the user's first prompt. Calling `session.prewarm()` on a `LanguageModelSession` also starts attestation, but as a fire-and-forget hint with no error reporting. Because Amara wants to react to failure, `authenticateIfNeeded()` is the better choice.